**Keeping shell variables away from a self-hosted Claude Managed Agents server**

A self-hosted Claude Managed Agents server can end up calling itself instead of the Claude API. That happens when `docker compose up` runs in a terminal whose `ANTHROPIC_BASE_URL` and `ANTHROPIC_API_KEY` were pointed at the server for the `ant` CLI, because Compose passes them along. A shell value of `ANTHROPIC_AUTH_TOKEN` can get through as well. Removing all three for every Compose command prevents the leak, and `env -u` does so:

```bash
env -u ANTHROPIC_BASE_URL -u ANTHROPIC_API_KEY -u ANTHROPIC_AUTH_TOKEN docker compose up --build -d
```